A junior associate expects a client to ask about the markets and hopes the meeting notes will quote a few recent articles. Her firm has no research service connected.

The `/pre-meeting` skill in Anthropic's Claude for Financial Advisors plugin, which builds a client review prep document, allows outside content only from a connected, vetted provider. Claude is told never to use a web search it chose to run, a fetched link or recall; a search the advisor asks for is the advisor's own. With no vetted provider connected, the document uses no outside source at all, and a market topic appears as a plain-English discussion point. The skill's stated reason is that a web result is often wrong or lacks context, and that unvetted content that sways a client's decision is a liability that a vetted provider's content is not.